NOS is a connector listed in the Claude marketplace at claude.com/marketplace/plugins/nos, and it is meant for viewing the latest news. According to its listing, the connector lets people stay up to date by asking news questions inside Claude. The answers, the listing says, are based on the best of nos.nl. An "Add to Claude" link appears on the listing page.